`audience` and `format=full` are the two query parameters on a Google Cloud metadata server identity token request for Workload Identity Federation (WIF) to the Claude API. `audience` should be the audience registered on the Anthropic side, such as `https://api.anthropic.com`. `format=full` makes the token carry the `email` claim, the readable address of the Google service account.

```text
GET http://metadata.google.internal/computeMetadata/v1/instance/service-accounts/default/identity?audience=https://api.anthropic.com&format=full
Metadata-Flavor: Google
```